Opus and Sonnet support for programmatic tool calling, the Claude Platform feature that has Claude call your tools from a code execution container, spans eleven model IDs. The seven Opus models are claude-opus-5-6, claude-opus-5-5, claude-opus-5, claude-opus-4-8, claude-opus-4-7, claude-opus-4-6 and claude-opus-4-5-20251101. The four Sonnet models are claude-sonnet-5-6, claude-sonnet-5-5, claude-sonnet-5 and claude-sonnet-4-6. Whichever you pick, the request also needs the code execution tool with version `code_execution_20260120` or later.